# Worked Example: Finding What Changed on a Confluence Page

A teammate asks what the most recent edit to a Confluence page changed. The calls below come from the API reference in the confluence-api skill of Anthropic's claude-tag-plugins repository, and the version numbers are illustrative.

First, request the page's history with the newest version at the top:

```
GET /api/v2/pages/{id}/versions?sort=-modified-date
```

Suppose the two latest entries are versions 8 and 7. The reference states that the Confluence Cloud REST API has no diff endpoint, so the comparison happens on the client. Each of these calls returns one historical version, including its body:

```
GET /api/v2/pages/{id}/versions/7
GET /api/v2/pages/{id}/versions/8
```

Diffing the two bodies locally answers the teammate's question. Histories exist for other content too, at `/api/v2/blogposts/{id}/versions`, `/api/v2/footer-comments/{id}/versions` and `/api/v2/attachments/{id}/versions`.

Version numbers also govern writes. Updating this page after reading version 8 means sending a `version.number` of 9, and a page update that does not increment the version gets a `409`. Blog posts share the shape of pages, and `PUT/DELETE /api/v2/blogposts/{id}` follow the same version rules.

To record which version was reviewed, the client could store a content property, which is arbitrary JSON attached to a page, blog post, comment, attachment or space. The `POST` body holds a `key` and a `value` of any JSON:

```
POST /api/v2/pages/{id}/properties

{"key":"last-reviewed","value":8}
```

A `GET` on the same path lists the page's properties. Changing this one later takes a `PUT` to `/api/v2/pages/{id}/properties/{propId}`, which requires `version.number`.